A film post-production house has a runbook line that reads "make sure it looks connected." Two engineers read it differently, so the lead wants pass conditions that leave no room for judgment.

For a Claude Enterprise MCP tunnel deployed with Helm, run:

```bash
kubectl -n mcp-tunnel get pods -l app.kubernetes.io/component=gateway
kubectl -n mcp-tunnel logs -l app.kubernetes.io/component=gateway -c tunnel-client --prefix --tail=-1 |
  grep -E "relay authenticated|at capacity"
```

The check passes when all three of these hold:

1. Each gateway pod has `2/2` in the `READY` column.
2. Your route names appear in the `relay authenticated` lines, which show that Anthropic accepted the connect token.
3. The output contains no `at capacity` line.

The runbook also needs a caution: a wrong domain or certificate isn't ruled out by these results. Only a real tool call from claude.ai proves that those are correct.